**Q: My long responses sometimes stop at a limit. Using the Anthropic Rust SDK, can I continue where the response left off? And can I control how long the server keeps working?**

Both became possible in version 0.5.0 of the Anthropic SDK for Rust, released on 2026-12-22, which added support for resumption and server timeouts. Resumption means continuing a response that stopped at a limit. It is a beta feature and takes two steps: send the `resumption-2026-10-08` beta, and enable `resumption`. For your second question, `server_timeout_minutes` sets how long the server works on a request. The same release turned `stop_details` in the beta types into a union, so check its type before you read a refusal's fields.